**`CLAUDE_OPUS_5_6`, `ClaudeOpus5_6` and `claude-opus-5-6`**

These three identifiers all select Claude Opus 5.6 in a messages request, each in a different Claude SDK. `Anthropic::Model::CLAUDE_OPUS_5_6` is the Ruby form, passed as the `model:` argument. `Model::ClaudeOpus5_6` is the Rust form, given to the `.model()` method of `MessageCreateParams::builder()`. In PHP, the string `'claude-opus-5-6'` can be supplied as the named argument `model:`.

```ruby
model: Anthropic::Model::CLAUDE_OPUS_5_6,
```

```rust
.model(Model::ClaudeOpus5_6)
```

```php
model: 'claude-opus-5-6',
```